**Keeping gateway user records intact after an email or name change**

People's names and email addresses change, which makes email a poor key for a user record at an LLM gateway. When Claude Desktop users reach the gateway through single sign-on, choose the identifier that the identity provider never changes, so the record outlasts such updates. If Okta signs your users in, that claim is `sub`, and the same holds for most other OIDC providers. If Microsoft Entra ID signs them in, the claim to use is `oid`.